The `/code-review` command of Anthropic's code-review plugin (anthropics/claude-plugins-official) carries a list of false positives that are not to be flagged during review and validation. It has six entries: pre-existing issues; something that appears to be a bug but is actually correct; pedantic nitpicks a senior engineer would not flag; issues a linter will catch, with no running of the linter to verify; general code quality concerns, such as lack of test coverage or general security issues, unless CLAUDE.md explicitly requires them; and CLAUDE.md issues explicitly silenced in the code.